Staring at an empty file, a graduate student knows she wants Claude to format her literature summaries the same way every time, but she has never seen what finished reusable instructions look like. She learns best by adapting something that already works.

She is writing a custom skill, a directory whose core is a skill.md file with a name, a description and instructions for Claude. Anthropic publishes example skills in its GitHub repository, and they can be used as templates:

```
https://github.com/anthropics/skills/tree/main/skills
```

She browses the examples, picks one to use as her template, and replaces its contents with her own summary rules. As with any downloaded skill, she reviews it before enabling it. Skills are available on Claude Free, Pro, Max, Ultra, Team and Enterprise plans, with code execution enabled.